**Filling the prompt cache without getting a reply**

A developer using prompt caching with the Claude API may want to load a prompt into the cache without having Claude write an answer. The Messages API supports this through the ordinary `POST /v1/messages` endpoint: ask for zero generated tokens, and the cache is populated while no response is produced. Concretely, this means giving the `max_tokens` body parameter the value `0`.